`betas` and `fallbacks` are the two options that turn on server-side refusal fallbacks in the Claude API's TypeScript SDK. Both are passed to the beta method, `client.beta.messages.create`. In this call, `betas` carries `server-side-fallback-2026-07-01`, and `fallbacks` lists `claude-opus-4-8` as the model that re-runs the request if Claude Fable 5.2 (`claude-fable-5-2`) declines it on policy grounds:

```typescript
const response = await client.beta.messages.create({
  model: "claude-fable-5-2",
  max_tokens: 16000,
  betas: ["server-side-fallback-2026-07-01"],
  fallbacks: [{ model: "claude-opus-4-8" }],
  messages: [{ role: "user", content: "..." }],
});
```